**Finding the real error behind repeated disconnects in VS Code**

A failure that ends the `claude` process again and again usually shows its actual error text when you run `claude` from a terminal in the same project. That is the second step for someone using the Claude Code VS Code extension. The first step is a plain resend, because a new message launches a fresh `claude` process and the conversation resumes. These two steps are the response to the extension notice `The connection to Claude Code ended`.